**The model picker in our internal tool lists both Claude Fable 5.1 and Claude Fable 5.2. Which one should be the default?**

Claude Fable 5.2 is the better candidate, since it is the current Fable model. Claude Fable 5.1 is the earlier, legacy version. You can keep it in the picker because it is still available, but Anthropic suggests considering a migration to Claude Fable 5.2.

Price points the same way. Per million tokens, Claude Fable 5.2 charges $8 for input and $40 for output, while Claude Fable 5.1 charges $10 and $50. At base prices, a month with 10 million input tokens and 2 million output tokens comes to $160 on Claude Fable 5.2 and $200 on Claude Fable 5.1.